**I always assumed you just summarize the chat once the context window fills up. Why would I do anything earlier than that?**

Waiting until the context is full is the reactive approach, and its drawback is a jarring interruption right when the limit is hit. The Claude Cookbook recipe "Session memory compaction" (January 2026) takes a proactive route instead. It builds the session memory, a structured summary of the conversation so far, in the background while the chat is still going. By the time compaction is needed, that summary already exists, so compaction is instant and the user avoids the abrupt context-limit break.